Skills in Anthropic's Claude for Manufacturing plugin that read "CAD connector live" or "CMMS connector live" need a record that a newly connected system is available before they take their live path. The plant profile supplies that record. After the connection is made, the `custom-connector` skill has Claude use the `onboarding` skill's reconfigure to update the system's line under `### Systems`, and the value it records there is `live (custom)`.